The Anthropic Terraform provider, kept in the GitHub repository anthropics/terraform-provider-anthropic, manages two groups of resources as code. The first group belongs to an Anthropic organization and includes workspaces and service accounts. The second group is Claude Managed Agents resources, such as agents, environments, and vaults. Both groups are handled by the same provider, which is in public beta.